**How do I look up a new hire by email and make them a developer?**

*I invited a colleague to our Claude Console organization as `user` and want a Python script to promote her. My lookup comes back empty, though.*

She probably hasn't accepted yet. The Admin API's `users.list()` doesn't return people whose invite is still pending, so the lookup yields `None` until they accept. Filter by email, handle that case, and change the organization role with `users.update()`:

```python
teammate = next(iter(client.beta.organization.users.list(email=INVITE_EMAIL)), None)
if teammate is None:
    print("Invite not accepted yet")
else:
    teammate = client.beta.organization.users.update(teammate.id, role="developer")
```

Here `INVITE_EMAIL` is the address you invited. These calls are in the Python SDK's beta `client.beta.organization` namespace (`anthropic>=1.1.0`). Promotion to `admin` is the exception: that role can only be granted in the Console.